**Q: New to Claude Code. What's the "auto-compact window"? Can I set it huge to give my model more memory?**

The auto-compact window is how full the context window is allowed to get before Claude Code compacts the conversation. It controls timing, and it can't enlarge the model's context.

Claude Code caps the value at the model's own context window, however you set it: the `/autocompact` command, the `--autocompact` flag, the `autoCompactWindow` setting, or the `CLAUDE_CODE_AUTO_COMPACT_WINDOW` environment variable. Asking for 500K on a model running with a 200K context window therefore leaves you at 200K. A larger value only helps when the model's context window has room for it.